Enterprises that want to build and operate production software continuously, with the engineering done autonomously but under governance, are the audience for one of the Claude-powered products on the Claude Marketplace. That product is Factory, which the marketplace labels an "Autonomous software engineering platform." By the listing's account, the method behind the help it gives enterprises is "governed autonomous engineering," and the model behind the platform is Claude.